**Scope suffixes in Zoom's granular OAuth scopes**

The partner-built Zoom plugin for Claude, in the GitHub repository anthropics/knowledge-work-plugins, includes a reference file, `skills/oauth/references/granular-scopes.md`, that pairs Zoom API endpoints with granular scopes, the OAuth scope strings listed for each endpoint. The endings of these strings follow several patterns.

Many endpoints accept a plain scope or the same scope ending in `:admin`. The Marketplace Manifest endpoints work this way. Exporting an app manifest from an existing app and validating a manifest both use `marketplace:read:app` or `marketplace:read:app:admin`, and updating an app by manifest uses `marketplace:write:app` or `marketplace:write:app:admin`. In Team Chat, "Perform operations on channels" follows the same pattern with `team_chat:update:archive_channels` or `team_chat:update:archive_channels:admin`.

A second pattern pairs `:admin` with `:master`. The QSS Dashboards endpoint "List meeting participants QoS Summary" takes `dashboard:read:list_meeting_participants_qos:admin` or `dashboard:read:list_meeting_participants_qos:master`. Its webinar counterpart, "List webinar participants QoS Summary", takes `dashboard:read:list_webinar_participants_qos:admin` or `dashboard:read:list_webinar_participants_qos:master`.

Other endpoints appear with an `:admin` scope alone. "List channel activity logs" in Team Chat has only `team_chat:read:list_channel_activity_logs:admin`. The three group-based channel endpoints are also admin-only: `team_chat:read:list_groups:admin` for "List channel members (Groups)", `team_chat:write:groups:admin` for "Invite channel members (Groups)" and `team_chat:delete:group:admin` for "Remove a member (group)".

SCIM departs from the longer format. One short scope, `scim2:admin`, is listed for every SCIM endpoint in the reference: creating, listing, getting, updating and deleting groups, and creating, listing, getting, updating, deactivating and deleting users.